The session errors in `ZoomVideoSDKErrors`, the error enum of the Zoom Video SDK for Windows, fall in the 3000+ range. Eleven codes are defined, numbered consecutively from 3001 to 3011, and each name begins with `ZoomVideoSDKErrors_Session_`. They start with `Session_Join_Failed` and end with `Session_Invalid_Param`. The partner-built Zoom plugin (anthropics/knowledge-work-plugins) gives the complete group in its Windows API reference.

```cpp
// Session errors (3000+)
ZoomVideoSDKErrors_Session_Join_Failed = 3001,
ZoomVideoSDKErrors_Session_No_Rights = 3002,
ZoomVideoSDKErrors_Session_Already_In_Progress = 3003,
ZoomVideoSDKErrors_Session_Dont_Support_SessionType = 3004,
ZoomVideoSDKErrors_Session_Reconnecting = 3005,
ZoomVideoSDKErrors_Session_Disconnecting = 3006,
ZoomVideoSDKErrors_Session_Not_Started = 3007,
ZoomVideoSDKErrors_Session_Need_Password = 3008,
ZoomVideoSDKErrors_Session_Password_Wrong = 3009,
ZoomVideoSDKErrors_Session_Remote_DB_Error = 3010,
ZoomVideoSDKErrors_Session_Invalid_Param = 3011,
```